Naming another company's product in an entry for the GitHub repository anthropics/claude-code-playground means adding a line for it to the Third-party notices section of the entry's README. Use of third-party names, logos, assets, datasets or trademarks needs permission unless it is clearly nominative. Any assets included have to belong to the repository's owners or be openly licensed, and they carry attribution where that is required. These conditions are set by the pre-flight checklist, `_template/PREFLIGHT.md`.